To make the value of connected context tangible for a team that is still only curious, HubSpot's Jon Blackwell suggests gathering information from several tools into a single view. The prerequisite is configured connections, for example Google Drive, Asana, Slack and calendar, after which Claude can draw on all of them at once. Blackwell, Manager of Business Systems, says this low-effort, high-visibility step tends to be what convinces teams, and calls it a Mission Control Dashboard, a first project for Claude Cowork.